**One Claude client, many kinds of calls: which ones get refusal retries?**

An application may send several kinds of API calls through a single Claude SDK client, and most of them are unaffected when refusal retries are installed. Just one call is intercepted: Create a Message in the beta namespace, whether it streams or not. Even for that call, a first request that fails with an error is handed back as it normally would be, with no fallback model tried. This narrow scope describes the beta client-side refusal fallback middleware.